HTML, PDF, Excel, SARIF, Markdown or JSON are the six formats in which an Accessfy accessibility report can be saved from Claude. Such a report covers a page or an HTML file. Saving it is handled by a slash command in Accessfy Accessibility Checker – WCAG 2.2, a Claude marketplace plugin, and that command is:

```
/report
```